So that a break already present on the next-release branch does not fail a contributor's work, a branch with commits of its own is compared from the commit where it left that release branch, in repositories that keep one. A `breaking-change-baseline-<name>` tag on one of the branch's own commits makes that commit the base. The default base is the `breaking-change-baseline` tag, or `main` without it, and the job is skipped when both are missing. The `CLAUDE.md` of `anthropic-sdk-typescript` gives these rules for `detect-breaking-changes`, which, where CI runs it, checks the base's generated tests against the branch.